Dana leaves long Claude Code tasks running and returns to find them stalled on a tool approval prompt. She maintains her own chat bridge and would like to answer those prompts from it. The bridge is a channel, an MCP server that pushes events into a session (research preview), and a channel with a trusted sender path can opt in to permission relay. She declares it in the MCP `Server` constructor in TypeScript:

```ts
capabilities: {
  experimental: {
    'claude/channel': {},
    'claude/channel/permission': {},
  },
},
```

Setting the optional `claude/channel/permission` key to `{}` declares that the channel can receive permission relay requests, so Claude Code forwards tool approval prompts to it for remote approval or denial. To opt out, she omits the key or sets it to `false`. Before v2.1.234, Claude Code treated `false` as declared.